**Review notes on a risk detection settings change for a self-hosted Managed Agents server**

A teammate proposed these values to set up risk detection emails on the team's self-hosted Managed Agents server.

| Item | Proposed value |
| --- | --- |
| `mail.port` | `465` |
| `mail.username` | `alerts` |
| `CMA_MAIL__PASSWORD` | not set |
| Email address | `Risk Alerts <alerts@example.com>` |
| `console.url` | `http://cma.example.com/console` |
| Settings file layout | a second `mail` section added below the first |

**Port.** Please switch to `587`. With 465, the server logs `mail.port: 465 is a port for TLS from the first byte`.

**Credentials.** A user name with no password gives `mail.username is set and the mail password is not`. Either set the `CMA_MAIL__PASSWORD` environment variable or drop `mail.username`. Setting only the variable fails as well, with `the CMA_MAIL__PASSWORD environment variable is set and mail.username is not`.

**Address.** The display name has to go. The server expects `local@domain`, so write `alerts@example.com`. Otherwise, expect `must be one plain email address`.

**Console address.** `console.url` is the setting that gives emails their link to the console, and this value breaks two rules. A scheme other than `https` is reported as `console.url is not an https URL`. The trailing `/console` is a path, which is reported as `console.url carries a path`. Keep only scheme, host, and port, as in `https://cma.example.com:8443`.

**Layout.** Two sections that share a name produce `a key is written twice`. Fold the new mail values into the existing `mail` section so that only one remains.